**I'm new to our sales team and keep hearing about "Salesforce in Claude." What is it exactly? And would it let me see deals in Claude that I can't open in Salesforce itself?**

Salesforce in Claude is a plugin for Claude that was built with Salesforce, and Anthropic announced it as a beta on September 15, 2026. It brings a seller's accounts, opportunities, and pipeline into Claude. On your second question, the plugin works under the seller's existing Salesforce permissions. The accounts, opportunities, and pipeline that it brings into Claude for you are governed by the permissions you already hold in Salesforce, so those permissions set what you see.